Claude Cowork's remote sessions, in beta, let scheduled tasks run at times when the user has no device connected. Anthropic stated this in the claude.com changelog entry of July 7, 2026 that brought Cowork to web and mobile: "Scheduled tasks run even when none of your devices is online." The entry presented it alongside the point that work carries on after a laptop is closed.